**Textbook passage: markers and previews on a Claude Managed Agents stream**

Some events in Claude Managed Agents (beta, header `managed-agents-2026-04-01`) are not the agent's finished work. Two such families, span events and event deltas, are easy to confuse because both surround a response, yet they answer different questions.

*Span events* are observability markers. They wrap activity so that its timing and usage can be tracked. There are five. `span.model_request_start` and `span.model_request_end` surround a model inference call. `span.outcome_evaluation_start`, `span.outcome_evaluation_ongoing` and `span.outcome_evaluation_end` surround the evaluation of an outcome, which is a goal defined for the agent to work toward. Of the two model markers, the closing one is where token counts appear, in `model_usage` (`modelUsage` in Java and PHP, `ModelUsage` in C# and Go).

*Event deltas* show content early. `event_start` says that an event has begun generating and gives that upcoming event's `type` and `id`. Each `event_delta` then supplies an increment of content and names the previewed event in `event_id`. A stream connection receives these previews only if it opts in with the `event_deltas` parameter, which is possible on session-level and per-thread streams. The spelling depends on the client: `event_deltas[]` in curl, `--event-delta` in the CLI, `eventDeltas` in Java and PHP, and `EventDeltas` in C# and Go.

Deltas exist only on the stream. The server never stores `event_start` or `event_delta` in the session's event history. Their names also depart from the `{domain}.{action}` pattern that persisted event types follow.

A developer asking how many tokens a model call used reads `span.model_request_end`. One who wants to show content while it is still being generated opts in to deltas.